**I'm new to Remote Control in Claude Code. Can I give all the sessions it launches the same settings, and what happens if I edit those settings later?**

Claude Code 2.1.321 added a `--settings <file>` option to the `claude remote-control` command. The settings file you name is applied to every session that `claude remote-control` starts:

```
claude remote-control --settings <file>
```

Editing the file has a consequence you should plan for. Once the file changes, no new session starts until you restart `claude remote-control`, so follow any edit with a restart.